**My Claude Code plugin has a `commands/` folder, but nothing in it seems to load and I never saw an error. What should I check?**

Look at `plugin.json`. A default component folder such as `commands/` is ignored when `plugin.json` sets the matching key, and that can happen silently. Claude Code 2.1.140 (May 12, 2026) added a warning for exactly this situation. The warning was shown in three places:

- `/doctor`
- `claude plugin list`
- `/plugin`

On 2.1.140 or later, run any one of them to see whether your folder is being passed over because of a key in `plugin.json`. The warning covers default component folders in general, with `commands/` being one example.